Three named data settings, which are zero data retention, HIPAA readiness and a customer-managed encryption key, keep a Claude Console organization from submitting connectors in the Console. They are examples rather than a complete list. The submission in question is a connector review request for sign-up from your connector, the beta feature that offers **Continue with Claude** to people adding your connector in Claude. An affected organization contacts Anthropic support instead.